`drop_block` is the preserved-thinking behavior under which the Claude API drops `thinking` blocks invalidated by edits to earlier turns; the alternative, `error`, fails the request. It applies to models with preserved thinking, such as Claude Fable 5.1. When it is used for measurement against an eval, as in Arms 2 and 3 of the three-arm validation protocol, it belongs in the eval runner's configuration. The measurement setting never goes into production code.